While testing a warehouse robotics dashboard from claude.ai, an engineer spots a `401` in his logs and assumes that the deployment is broken. The dashboard's MCP server is behind a Claude Enterprise MCP tunnel, and the line comes from `mcp-proxy`, the proxy in the tunnel stack.

The `status` field of a `request completed` line holds the MCP server's response. He reads it on the line that has the connector's hostname in `request_host`:

| What the log shows | Meaning |
| --- | --- |
| `200` or `202` at the time of the request | The tunnel works |
| `401` before sign-in | Normal |
| A different status, or no line for the call | Find where the request failed |

His `401` predates the tester's click on **Connect**, so it's expected. The line to judge is the one for the tool call made after sign-in.